**Code review: `VectorDB.search`**

This review covers the Python search method of `VectorDB`, the in-memory store in the Claude Cookbook's Contextual Retrieval guide (September 2024). The class creates embeddings through Voyage AI, keeps them on disk to avoid recomputation, and finds the chunks closest to a query by cosine similarity. This method does the last of those three jobs.

```python
def search(self, query: str, k: int = 20) -> list[dict[str, Any]]:
    if query in self.query_cache:
        query_embedding = self.query_cache[query]
    else:
        query_embedding = self.client.embed([query], model="voyage-2").embeddings[0]
        self.query_cache[query] = query_embedding
    if not self.embeddings:
        raise ValueError("No data loaded in the vector database.")
    similarities = np.dot(self.embeddings, query_embedding)
    top_indices = np.argsort(similarities)[::-1][:k]
    top_results = []
    for idx in top_indices:
        result = {
            "metadata": self.metadata[idx],
            "similarity": float(similarities[idx]),
        }
        top_results.append(result)
    return top_results
```

**Caching.** `query_cache` is a dictionary from query text to its `voyage-2` embedding. A repeated query skips the embedding call, which speeds up evaluation, where the same searches recur. When `save_db` runs, the cache is converted to JSON and pickled next to the embeddings and metadata.

**Ranking.** A single `np.dot` scores every stored chunk against the query. `np.argsort` orders the scores, `[::-1]` reverses them so the highest come first, and `[:k]` keeps the best k, 20 unless the caller says otherwise.

**Result shape.** Each hit is a dictionary with two keys, `metadata` and `similarity`. The metadata record saved for every chunk has five fields: `doc_id`, `original_uuid`, `chunk_id`, `original_index` and `content`. A caller therefore reads the chunk's text as `result["metadata"]["content"]`.

**Empty database.** Searching before any data is loaded raises a `ValueError`. The check comes after the query is embedded, so an uncached query still makes its Voyage AI call first.